An IT lead expects every stale conversation to be gone the moment its time is up. On a field engineer's laptop, offline at a remote site for two weeks, expired chats are still listed, and a colleague's old chat survived while it sat open on her screen.

Both results are normal for automatic deletion in Claude Desktop on third-party (3P), which keys such as `chatSessionRetentionDays` turn on. The app deletes whole sessions in the background. A session that is running or open on screen is skipped until a later pass. In 20.10192.0 or later, opening a chat or task also counts as activity.

The engineer's laptop gets its configuration from a server. On such a device, the app stops deleting idle sessions shortly after it loses contact with that server, which is why his expired chats remain.